**Checking traffic, organic queries and index status from Claude**

Questions about which channel, source or landing page brought traffic and key events, about organic queries and pages, or about index status and sitemaps draw on Google Analytics 4 and Google Search Console. OG Ads Manager, a Claude marketplace plugin, groups these two Google services, used with Opus Growth, in a single component. Its listing calls that component `analytics-search`.